**CLI way to expose a local repo to project threads? And can each thread get its own checkout?**

For Claude Code Projects (public beta), go to the folder and start Remote Control, then leave the command running:

```bash
claude remote-control
```

That makes the folder available to threads that Claude runs on your computer. The machine needs Claude Code v2.1.302 or later, and on Team and Enterprise plans an Owner must have Remote Control on for the organization.

In a git repository, add one flag so that every thread there works in its own worktree and not in the folder itself:

```bash
claude remote-control --spawn worktree
```

This matters for parallel work, because two threads in one folder at once can overwrite each other's changes. If the command quits, the thread stops.